**How preserved thinking affects multi-turn requests to Claude Opus 5.6**

Preserved thinking matters for applications that send thinking blocks, the parts of a response that hold the model's thinking, back to Claude Opus 5.6 (`claude-opus-5-6`) in later requests. If such an application also edits earlier turns of the conversation, the request can return a 400 error. Adaptive thinking is always on for Claude Opus 5.6, so developers who both return thinking blocks and change past turns should read Anthropic's preserved thinking guide, which explains why the error occurs.